**Pointing CLI sign-in at the EFS workspace**

*I'm pretty new to the `ant` CLI. Our platform has several workspaces, and only one has Enterprise Frontier Safeguards on. How do I make my Messages API requests go through that one?*

Use a CLI profile for that workspace. First sign in under the profile, then activate it, and finally confirm the result:

```bash
ant profile activate <profile>
ant auth status
```

Replace `<profile>` with the name of the profile that you signed in under. The confirmation step matters because a Messages API request goes through the workspace that its credential acts on. If your sign-in acts on a different workspace, the request can succeed without Enterprise Frontier Safeguards (EFS).